Which usage limits govern Claude's work inside a spreadsheet? They are the same limits that apply to the person's existing Claude account. That holds because activity in Claude for Excel, the Excel add-in for Pro, Max, Team, and Enterprise plans, is associated with the Claude account the person already has.